**Q: We have a Claude Console organization. Can we group cost by project tag as well?**

No. Reports by claude.ai project and by project tag (a label such as `cost_code` with a value such as `CC-4410`) are a beta feature available only to Claude Enterprise organizations. You can still split up your spend, though. In a Claude Console organization, the Usage and Cost Analytics API breaks cost down by workspace, so request that breakdown in place of a project or tag one.